**Q: Attach a workspace to a federation rule, then detach it. Rust SDK. How?**

Use `client.beta().organization().federation().rules().workspaces()`, a beta resource in the Anthropic Rust SDK that manages the workspaces of one federation rule. It has three methods.

To attach a workspace, call `add(WorkspaceAddParams)`, which sends `POST /v1/organizations/federation_rules/{federation_rule_id}/workspaces` and returns a `BetaFederationRuleWorkspace`. To see what is attached, call `list(WorkspaceListParams)`, a GET on that same path that returns `Page<BetaFederationRuleWorkspace>`. To detach one, call `remove(WorkspaceRemoveParams)`, which sends `DELETE /v1/organizations/federation_rules/{federation_rule_id}/workspaces/{workspace_id}` and returns `WorkspaceRemoveResponse`.

```rust
// params: WorkspaceAddParams -> BetaFederationRuleWorkspace
client.beta().organization().federation().rules().workspaces().add(params).await
```